Whether the user is a legal professional, and if not whether they can reach an attorney, sorts daily users of Anthropic's employment-legal plugin into three groups. Attorneys, paralegals and legal ops staff under attorney oversight pick the first. Founders, business leads, contracts managers, HR and procurement people who can consult an in-house or outside attorney pick the second. Anyone handling the work with no regular attorney access picks the third. The question appears in the plugin's cold-start-interview skill in the claude-for-legal repository.